The Office Telemetry Log can list add-in CPU events and add-in runtime error events, which makes it useful for investigating crashes and hangs with Claude for M365. It has one important condition: it records events only after the `EnableLogging` policy is turned on. Until an admin enables that policy, the log stays off. Like the other Windows and Office records, it exists on Windows only.